**Q: I went looking for the safety testing write-up on Claude Mythos 5.2 and only found one that also names Fable. Is there a Mythos-only version I'm missing?**

You found the right document. Claude Fable 5.2 and Claude Mythos 5.2 share one system card, and it covers the safety evaluations and deployment decisions for both. It is published at:

https://www.anthropic.com/document/claude-fable-5-2-mythos-5-2-system-card

The pairing matches how the two names relate. Claude Mythos 5.2 is the same model as Claude Fable 5.2, with the same specifications and pricing, and it is available only to organizations verified through Anthropic's verification programs. Whichever of the two you are evaluating, this system card is the one to read.